Reporting partial output from a slow background tool takes more than Anthropic's Python async tool loop tutorial for the Claude Messages API provides. Its waiting code notices only finished calls and needs to pick up new output as well. Its results helper needs some means other than `status` to separate the first running result of a call from later reports, because that field holds the same value for each. If the helper skips a report, its output is kept and no request goes out. These reports are called progress updates.